`OfAuto` selects the auto permission policy for the Claude Managed Agents agent toolset in the Go SDK's beta API. It is a variant of the `PermissionPolicy` union and takes a pointer to an empty `anthropic.BetaManagedAgentsAutoPolicyParam`. Placed inside the toolset's `DefaultConfig`, it makes auto the toolset's default policy.

```go
OfAgentToolset20260401: &anthropic.BetaManagedAgentsAgentToolset20260401Params{
    DefaultConfig: anthropic.BetaManagedAgentsAgentToolsetDefaultConfigParams{
        PermissionPolicy: anthropic.BetaManagedAgentsAgentToolsetDefaultConfigParamsPermissionPolicyUnion{
            OfAuto: &anthropic.BetaManagedAgentsAutoPolicyParam{},
        },
    },
},
```

This block forms one entry of the `Tools` slice passed when the agent is created.